**When bundled code runs and referenced files load**

An Agent Skill folder can include executable code and reference files, and an AI agent draws on them only as needed while it carries out the skill's instructions. Using them is optional, so an agent may simply follow the instructions in `SKILL.md`. In the three-stage loading model of Agent Skills, which begins with discovery and activation, this step of doing the work is called execution.